**Getting the OneSignal SDK into a codebase**

To have the OneSignal SDK installed in a codebase from Claude Code, a developer asks "set up OneSignal". Claude works out the platform or framework from the project itself, offers guidance on uploading push credentials, installs and configures the SDK, and leaves a debug-only verification helper in place. This work belongs to the `setup` skill, part of the OneSignal plugin.